**When delivering an answer fails**

A custom tool finishes its work, but the request that carries its result fails. In Claude Managed Agents the call keeps waiting, since a tool call stays open until it is answered, and the same holds for an approval decision that never arrives. A Python client for a session with async tools reduces that risk by allowing many more retries on these requests. The reference client does it with `client.with_options(max_retries=100)`.

```python
reply = {"type": "user.tool_confirmation", "tool_use_id": call.id, "result": "allow"}
client.with_options(max_retries=100).beta.sessions.events.send(session.id, events=[reply])
```